**Q: Pydantic's Logfire plugin only instruments FastAPI, right? We also use SQLAlchemy and httpx.**

No, FastAPI is just one of the libraries it covers. The Logfire plugin, made by Pydantic and available in the Claude marketplace, adds Logfire observability to Python applications and provides auto-instrumentation, meaning instrumentation that is set up automatically, for several libraries. Its listing names four of them: FastAPI, httpx, asyncpg and SQLAlchemy. Both of the other libraries you use, SQLAlchemy and httpx, are on that list. The description ends with "and more", so those four are examples and not the complete set, though the listing does not spell out which other libraries are included.